**Q: I enabled computer use in the Claude Code CLI on my Mac, but Claude keeps running shell commands instead of clicking things. Is it broken?**

That behavior is intended. Computer use, where Claude sees and controls your screen, is the broadest and slowest way to interact with an app or service, so Claude tries the most precise tool first:

1. An MCP server, if you have one for the service.
2. Bash, if the task is a shell command.
3. Claude in Chrome, if the task is browser work and you have it set up.
4. Computer use, if none of those apply.

Screen control is reserved for what nothing else can reach: native apps, simulators such as the iOS Simulator, and tools without an API. Give Claude one of those tasks to see it click and type.